**Q: So my Claude Code command asks which features to switch on, and then which auth method to use. How do I let people tick several boxes, and should both questions work that way?**

Only the first one should. AskUserQuestion, the tool a slash command uses to ask the user questions, has a `multiSelect` setting per question. The command-development skill's interactive-commands reference (plugin-dev plugin, anthropics/claude-plugins-official) uses `multiSelect: true` for "Which features do you want to enable?", where the user can select any combination of the options: none, some or all.

Mutually exclusive choices should not use multi-select. Authentication is the reference's own example of this case:

```markdown
Question: "Which authentication method?"
multiSelect: false  // Only one auth method makes sense
```

Set `true` on your features question and `false` on the auth question.